**Q: New to this. How do I add the claude-quickstarts pull request review crew to my own repo's GitHub Actions?**

There are three steps.

1. Copy the app's folder, `pr-review-crew/` in claude-quickstarts, into your repository as `tools/pr-crew/`. Leave out `tinyshop/` and `tests/`, because your own pytest run would otherwise collect their tests.
2. Copy `ci/review.yml` to `.github/workflows/review.yml`. This is the workflow that runs the crew's jobs.
3. Add your Anthropic API key as a repository secret named `ANTHROPIC_API_KEY`.

Note that the folder's name changes in the move, from `pr-review-crew/` to `tools/pr-crew/`. The crew's CI README also advises trying all of this on a scratch repository first.